**Q: My understanding is that the product-legal plugin's regulatory check drops out if we're shipping to the same users, sectors and jurisdictions as today. True?**

True. In the Eight-Category Launch Review Framework of Anthropic's Product Counsel plugin (`product-legal`), the regulatory / sector-specific category is auto-skipped when users, sectors and jurisdictions match the existing product's. Otherwise it asks whether the launch touches a regulated sector, audience or jurisdiction. Example sectors are health, financial services, children and students, insurance, telecommunications, employment and advertising; jurisdictions include US federal, US state, EU, UK and other regions the product reaches. Accessibility and export-control regimes are considered where relevant. Claude is told to cite the controlling primary sources and verify they are current, because regulated sectors and jurisdictions change frequently.